A buyer collected plating bids from vendors and recorded which one won. The estimator now wants the quote to use that decision.

Anthropic's Claude for Manufacturing plugin connects the two steps. Where the `supplier-quote-request` skill ran a sourcing event for an outside-processing line and the buyer recorded a decision, the quote-build skill treats the line as *sourced*. It prices the line from the awarded break in the selection record, defined in `shared/contracts/supplier-bid.md`. On the internal sheet it cites the supplier, `bid_ref`, the bid date, `decided_by` and `decided_at`. The supplier's production lead time goes into the date check. The supplier's name and price stay off the customer quote.